**Q: We're considering a small classifier to flag difficult user turns so we can raise Claude's effort just for those. Reasonable, or is there something simpler?**

Per-message effort on the Claude API varies effort (how many tokens the model spends) between user turns while keeping the cached prefix, and something does have to decide which turns are hard. There are two options.

One is the task type, where your application already knows it. If the app can tell a routine request from a demanding one, that knowledge can set the level.

The other is a classifier like the one you describe. Its own wait counts in the result, and so do its mistakes, such as a hard turn labeled routine. Include both when you time and score the setup on your eval.